Long recordings are not recommended with Zoom raw data on iOS, where battery consumption is higher, app performance may be affected, and access is more limited than on desktop platforms. These warnings come from the Raw Recording guide in the Zoom plugin. An iOS app that still needs raw frames receives each as a `CVPixelBuffer` in this delegate method:

```swift
func onRawDataFrameReceived(_ pixelBuffer: CVPixelBuffer) {
    // Process video frame
}
```

The delegate is attached with `canvas.delegate = self` to a `ZoomVideoSDKVideoCanvas`.